# Decision guide: which linked billing error matches the customer's account?

With linked billing (in beta on the Claude API), your OAuth app sends requests that a customer's Claude organization pays for. The state of the customer's account decides which refusal you receive.

| Customer's situation | Error |
| --- | --- |
| Linked, billing not yet set up | `403 user_profile_not_billable` |
| Billing set up, no credit when the request arrives | `402 linked_organization_spend_limit_reached` |
| Anthropic can't bill the organization, for example because it's suspended | `402 linked_organization_billing_unavailable` |
| Credit runs out after Claude has started replying | `linked_organization_billing_unavailable` |

**No billing yet.** Ask the customer to buy credits on their Billing page, then resend. Purchases can take some time to apply, so if either of the first two errors persists, try later.

**Spend limit reached.** The response leaves out which limit was hit. Someone with the Admin or Billing role at the customer should look at three places in the Claude Console: the spend cap for your app under Linked platforms, the organization's monthly limit under Spend limits, and the credit balance on the Billing page. A cap set on your app's page replaces the default cap for all linked platforms. A balance above $0 USD doesn't rule credit out, since some credits can't pay for linked billing requests.

**Billing unavailable.** Timing is the clue. Before a reply starts, the organization can't be billed and the response gives no reason, so the customer should check their Claude account and billing status with Anthropic. After a reply starts, exhausted credit is the usual cause, although a suspension can also cut a reply. A request that isn't streamed returns HTTP `402` either way, which hides the timing. In that case, ask for both the account check and the credit purchase.